A symbolic link that you `@` mention in Claude Code goes unread if it is broken or if it points outside the project. Find out which case you have before acting. A broken link needs to be repaired, while for a working link you tell Claude to read the target file. Both situations produce the same text: `not read: symlink is broken or leaves the project`.